# The custodian's place in a client review prep

A custodian, such as Schwab, is the system that holds a client's accounts. The `/pre-meeting` skill of Claude for Financial Advisors, an Anthropic plugin for Claude Cowork, describes it as the legal record of what those accounts contain. The skill also marks its limit: a custodian computes nothing on top of that record, so it supplies no performance vs. benchmark, no target allocation and no drift.

Custodians know accounts and their owners, but they have no notion of a household. For that reason the skill tells Claude to find the household's accounts before anything is read, following the plugin's rule in `partials/rules/account-only-systems.md`. The custodian read then goes out with the accounts that the advisor confirmed.

Some of what a custodian reports overlaps with what a portfolio platform (for example Orion Connect, Addepar or Envestnet/Tamarac) reports. The skill handles the overlap by dividing the custodian's schema into two groups, one shared with the portfolio platform and one that only the custodian supplies. For the shared group, the advisor is asked once which system is the book of record, and those figures come only from the system named. The arrangement keeps one system's balances and holdings from ever sitting beside the other's.

Connecting a custodian is optional. When none is connected, the skill has Claude leave it out completely: there is no read, no "pending" marker, no gap line, no offer to connect it and no mention in the close. The shared figures are taken from the portfolio platform. The single exception arises when the advisor asks what Claude would need. The custodian is named in that answer, as the accounts, scheduled transfers and open account alerts that it would add.